**Sending a PDF with charts and graphs to Claude**

Many PDFs, such as research papers, mix paragraphs with charts and graphs. A developer using the Claude API can send such a file in a way that handles the visual elements as well as the text: encode the whole PDF as base64 and place it in a message as a content block with `"type": "document"` and `"media_type": "application/pdf"` in its source. This method, the base64 PDF document block, is the one shown in Anthropic's Claude Cookbook notebook on uploading PDFs via the API.